**A thread finished and opened its PR yesterday, yet it's consuming usage again. How do I make it quit?**

It is probably still watching the pull request. In Claude Code Projects (public beta), a thread is the session Claude starts for a task. An idle thread that watches a pull request wakes up when CI fails or when a review comment arrives on that pull request, and it uses your plan again when it does.

To end that, open the thread and ask it there to stop watching, for example:

```text
Stop watching the pull request.
```